**My Python research agent has two phases: gather, then write. I'd planned to hand the same beta tool runner a smaller `tools` set for phase two. Any problem with that on the Claude API?**

There is one. On SDK releases with the thread helper (Python `anthropic` 2.2.0 or later) and on platforms that support threads, the runner uses a message thread (beta), a server-held conversation on which `system` and `tools` are fixed between turns. You have two ways out:

1. Build a second runner for the writing phase. It gets a new thread with the new values.
2. Create the runner with no thread at all: `tool_runner(..., thread=False)`.

If the conversation carries over, existing `thinking` and `redacted_thinking` blocks become invalid on models such as Claude Opus 5.6, and the new create request can return a 400, so leave those blocks out.